**Q: I administer Claude Tag, and we're about to open one of our existing channels to a partner organization. My understanding is that the access bundles we attached to it stay in force afterward. Can you confirm?**

Yes, you have it right. The Claude changelog entry of October 14, 2026 states: "Access bundles attached to a channel keep applying once it becomes a Slack Connect channel." A Slack Connect channel is one shared with another organization, which is what your channel will become. Whether Claude answers in the shared channel is a setting of its own: that beta option is off by default, and an Owner or a Claude Tag admin can enable it.